# Five mistaken beliefs about configuring the browser and computer toolsets

The Anthropic Python and TypeScript SDKs offer beta toolset classes for browser use and computer use. Each class is configured through its constructor, and several assumptions about that configuration are wrong.

**"The options behave differently in each language."** Their meaning is identical. `configs` chooses which members (the individual tools) are enabled, `confirm` is the callable that approves or refuses a call, and `tool_configs` (`toolConfigs` in TypeScript) adds fields such as `cache_control` to the `tools` entry.

**"I can swap `confirm` mid-run."** Every option is fixed once the instance is constructed.

**"A desktop can have a file policy."** The computer class is limited to the three options above. Three more belong to the browser class alone:

| Python | TypeScript | Purpose |
| --- | --- | --- |
| `url_policy` | `urlPolicy` | Called before each `navigate` to a URL |
| `file_policy` | `filePolicy` | Upload roots and download path exposure |
| `_browser_state` method | `browserState` | The state report |

**"Some setting enables parallel calls on a toolset."** None does. One toolset handles its calls sequentially, and that behavior is permanent.

**"My desktop `confirm` can refuse only the dangerous clicks."** For a computer call it is given the tool and the tool's input, never the screen. A `left_click` at some point might press Cancel or complete a purchase, and the input doesn't reveal which. Decide which tools need approval from the applications Claude can reach on that desktop.